A session budget in Claude Managed Agents (beta `managed-agents-2026-04-01`) is a hard cap on what one session may spend, and it is list-priced: consumption is counted at list prices. Its limit lives in the `max_list_cost` object. The only supported value for that object's `currency` is `USD`, and the `amount` beside it is in cents, so this object sets a limit of $25.00:

```json
"max_list_cost": { "amount": "2500", "currency": "USD" }
```